**We're moving a fast ticket classifier to Claude Sonnet 5.6. It currently runs with thinking off. Will the same request just work?**

No. Claude Sonnet 5.6 always thinks, and Messages API code that turns off thinking fails on any model that always thinks. Remove the thinking-off setting and start at `low` effort when you move.

Low effort is also the portable option for future model changes. It works on models that allow turning off thinking, such as Claude Haiku 5.5 and Claude Sonnet 5.5, and on models that always think. A thinking-off value in `thinking.type` works only on a model that accepts that specific value.